Health-check pings and real customer calls share one workspace at a fleet-maintenance reporting vendor, and a mix of both now fails with a 400 error coded `storage_not_approved`. That workspace on Claude Platform has Enterprise Frontier Safeguards (EFS) on.

This code, like `human_review_exemption_not_approved` and `access_transparency_not_approved`, is an approval error. The vendor checks these causes:

* **No approved user profile ID.** Confirm that the request carries one.
* **The vendor's own request.** The pings qualify. A platform shouldn't send its own requests through that workspace.
* **An inactive feature.** If `storage` or `human_review_exemption` is still `inactive` after a few minutes, check whether the customer was marked while the vendor had only the zero data retention terms, and ask the Anthropic account team about any other cause.

If refusals continue a few minutes after both features are `active`, the vendor asks its account team.